**Q: I'm pretty new to evals and was browsing the Code with Claude talks. The Replit one has someone from Anthropic in it too. What did she talk about?**

That was Hannah Moran of Anthropic, who joined Michele Catasta, Replit's President & Head of AI, in the session on evaluating and improving Replit Agent. An eval is a test of how a model performs. Moran spoke on what separates two kinds: evals that look rigorous, and evals that actually help teams adopt new models with confidence. Her topic sat beside Catasta's account of ViBench, the public vibe-coding benchmark from Replit's team, and of the offline/online evaluation loop behind Replit Agent.